Five requirements describe an acceptable pricing report from a Claude Managed Agents session: one `report.md` in /mnt/session/outputs/, a source URL for each claim, a summary table with a row per competitor, run-date prices with each row saying where it was read, and no leftover placeholders, TODOs or empty sections. Written as Markdown bullets, they form the text rubric of a `user.define_outcome` event, shown here in Python.

```python
rubric = {
    "type": "text",
    "content": """- Output is a single `report.md` in /mnt/session/outputs/
- Every claim cites a source URL
- Includes a summary table with one row per competitor
- Prices are current as of the run date and each row says where it was read from
- No placeholder text, TODOs, or empty sections remain
""",
}
```